**Q: Will PR Steward fix any red check, and does it keep retrying flaky ones until they pass?**

No on both counts, if you've given it no instructions. PR Steward is the Claude agent that works on GitHub pull requests you open. Its default for a failing check is to fix it and push when the failure is in code that the pull request touches.

For a flaky check, the default is a single re-run of the failed job, under either of two conditions: the job failed before any test ran, or the job passed earlier on the same commit.

These defaults are instructions to Claude and describe what PR Steward aims to do. A `.claude/skills/steward/SKILL.md` file changes most defaults for a repository.